**An older Google Cloud project adopts Claude Sonnet 5.5**

A project that began calling Claude before August 31, 2026 later moves to Claude Sonnet 5.5. The date that counts is its first use of any Claude model on the platform, not of this model. If it resends thinking after changing its tools and leaves `prefix_mismatch_behavior` (beta) unset, it can receive a 400 error or no error. A project whose first use fell on or after that date receives the 400. This prefix check rule belongs to Claude Models on Google Cloud (Google managed) and also covers Claude Fable 5.1, Opus 5.5, and Haiku 5.5.